An iterative tuning loop on a Claude-powered app can run for round after round and still leave minor failure types untouched. The reason lies in how each round chooses its fix: the analyzer is asked for the one behavior that most often costs the grade on the eval, and a bucket of failures worth one or two cases is not that behavior. In eval hill-climbing, the many small buckets that this worst-bucket-first analyzer never reaches are called the long tail, and categorizing all the remaining failures is what brings them to light.